Claude Fable 5.2 and Claude Mythos 5.2 treat the computer use tool version `computer_20251124` differently depending on the platform. They reject it on Claude Models on Google Cloud (Anthropic managed), and they reject it on every other platform with a single exception: Amazon Bedrock. A request that pairs either model with `computer_20251124` should therefore be expected to be refused anywhere outside Bedrock.